An integration that needs to remove a conversation from Zoom Revenue Accelerator sends DELETE to `/zra/conversations/{conversationId}`, the operation called `deleteConversationById`. Fetching the information for one conversation uses that same path with GET, under the operation ID `getConversationDetail`. For a list of conversations, the request is GET `/zra/conversations`, which the endpoint inventory in the partner-built Zoom plugin for Claude identifies as `listAllConversations`.